The migration from Claude Platform's legacy global routing opt-out to the new geo controls has no pricing impact on legacy models. Those models, earlier than Claude 4.6, don't support `inference_geo` and stay at standard pricing. Newer models are treated differently: Claude 4.6 and later follow current data residency pricing, where US-only inference (`inference_geo: "us"`) costs 1.1x the standard rate. Migrated workspaces were given `default_inference_geo: "us"`, so that rate is the relevant one for their requests to newer models.